A developer is building a release dashboard where an engineer clicks Approve or Reject whenever the agent wants to run a shell command. The session has stopped and is waiting, and the buttons need something to send.

In Claude Managed Agents, a paused tool call is answered with a `user.tool_confirmation` event. Approve maps to `"result": "allow"` and Reject maps to `"result": "deny"`:

```json
{ "type": "user.tool_confirmation", "tool_use_id": "sevt_abc123", "result": "allow" }
{ "type": "user.tool_confirmation", "tool_use_id": "sevt_def456", "result": "deny", "deny_message": "Read .env.example instead" }
```

The `tool_use_id` is the event ID (`sevt_...`, not a `toolu_` ID) of the `agent.tool_use`, `agent.mcp_tool_use` or `agent.custom_tool_use` event that triggered the pause. If the engineer clears several pending calls at once, the dashboard can put all the confirmations in one `events` request.